**Q: A teammate told me to log `input_transformations`, but it isn't inside `usage` or anywhere else in my Messages API responses. Where does it live?**

It is a top-level field of the response body, a sibling of `usage` rather than a child of it. If it is missing entirely, you probably aren't sending the beta header:

```http
anthropic-beta: thinking-binding-controls-2026-08-01
```

With that header, every response from a thinking-capable Claude model includes the field. It is `[]` when no thinking block was dropped and none failed the preserved-thinking check, which compares replayed blocks against the history that produced them on models such as Claude Fable 5.1. Otherwise it holds one entry per affected block. Without the header the field is absent, and thinking-block drops happen silently.